**We run a lot of disputes at once, and sometimes a new letter turns out to come from someone we're already dealing with. Will the litigation-legal plugin notice that when it triages incoming mail?**

It checks for exactly that. Each inbound triage in the litigation-legal plugin, part of Anthropic's anthropics/claude-for-legal repository, cross-checks `matters/_log.yaml`, the log of tracked matters, for related matters. A matter counts as related when it has the same counterparty or an overlapping subject. If the triage finds one, it flags the match and offers to add the inbound item as a related_matter entry. The addition is an offer, so the decision to make the link is left to you.